Ten active developers on a Claude apps gateway with two replicas generate 20 STS calls an hour under per-developer role assumption, at a rate of one call per developer, per hour, per replica. Those calls happen while requests are being served, so the private subnets hosting the gateway need an outbound route to STS. With `assume_role` on an Amazon Bedrock upstream (Claude Code v2.1.281 or later), provide a NAT gateway, or an STS interface VPC endpoint that answers for `sts.<region>.amazonaws.com`.